**UKG Anywhere for Claude: an overview**

UKG Anywhere for Claude is a plugin in the Claude marketplace, listed at claude.com/marketplace/plugins/ukg-bryte. Its purpose is to bring a company's HR and workforce data into Claude, and it does so via the UKG MCP server, which is the connection that carries the data from UKG to Claude.

The plugin is organized into four skills, each covering one area of that data. Every skill has a display name and an identifier:

| Display name | Identifier |
|---|---|
| UKG Directory | ukg-directory-skill |
| Time Off & Accruals | time-off-skill |
| Employee Pay Statement | employee-pay-statement-skill |
| Search Documents | search-documents-skill |

The directory skill shows how narrowly a skill's job is defined. The ukg-directory-skill answers questions about people in the UKG directory, and it is read-only, meaning that it looks information up without changing it. It can say who someone is and give that person's employment details, work location and work email. Reporting lines fall within its scope as well: it answers who reports to whom, and this includes team rosters and org charts, the diagrams of how people in an organization report to one another.

Buying the product goes through a specific role. According to the marketplace listing, UKG customer administrators can request purchase of UKG Anywhere.